Picking a Haiku model for a long chat that needs automatic summaries leaves one listed option on either Microsoft Foundry hosting variant (Anthropic or Azure) and on Claude Models on Google Cloud (Google managed). Claude Haiku 4.5 is not it; that model is listed for threshold compaction only under Managed Agents on other platforms, such as the Claude API. The option for the Messages API beta on these three platforms is Claude Haiku 5.5.